Alone in a quiet kitchen, a home baker kneads dough and wants to ask Claude questions without touching the phone between them. The baker also tends to trail off mid-sentence and worries about being cut short. Hands-free mode, the default way of talking in Claude's voice mode, covers this. In hands-free mode Claude listens continuously and responds when the speaker finishes a thought, so after voice mode is started there is nothing to hold or tap. Claude is designed to handle natural pauses, and the baker can speak at an unhurried pace. Should Claude begin answering too early anyway, the fix is to start speaking again, and Claude will stop and listen. Hands-free mode works best in quiet environments, so it suits the empty kitchen better than one full of talking guests.